Every request from a solar installer's quoting tool passes through one shared Python helper, which adds a fixed token allowance for the model's reasoning. The tool works on Sonnet 4.6, but a trial on Sonnet 5 fails with a 400 error.

That allowance is `budget_tokens`, a field of the `thinking` parameter, and newer models have removed it. The Claude API returns a 400 when it is sent to Fable / Mythos 5/5.1/5.2, Opus 4.7 and later, Sonnet 5 and later, or Claude Haiku 5.5. On Opus 4.6 and Sonnet 4.6 it is deprecated in favor of adaptive thinking, which takes no budget. The helper should therefore drop the field for all of these models:

```python
# before
thinking = {"type": "enabled", "budget_tokens": 4096}

# after
thinking = {"type": "adaptive"}
```

Only models older than these still use the `budget_tokens` form.